`/low-stock` and `/merchant-center-issues` are commands included in Windsor.ai for E-commerce, a Claude marketplace plugin. `/low-stock` lists products running low on stock and gives the days of stock left at the current sales rate. `/merchant-center-issues` lists Google Merchant Center products with errors or disapprovals, grouped by issue, with the fix for each.